Teams running Claude Managed Agents (beta) in a self-hosted sandbox need a custom tool when the agent must reach a service that authenticates through an environment variable. With a custom tool, the orchestrator that already holds the secret executes the call and sends back the result. The detour is needed because self-hosted sandboxes do not yet support the vault credential type built for this case, `environment_variable`.